### Versioning page or deprecations page: which one?

**Question.** Shouldn't the Claude model versioning docs also tell me when a version gets retired? Seems like the same topic to me.

**Answer.** Claude Platform treats these as two questions, each with its own page. "Model IDs and versioning" (https://platform.claude.com/docs/en/about-claude/models/model-ids-and-versions) explains how model IDs, aliases and pinned snapshots work. "Model deprecations" (https://platform.claude.com/docs/en/about-claude/model-deprecations) gives the lifecycle status and retirement commitments for every Claude model. Take Claude Sonnet 5.5 as an example. To understand how an ID like `claude-sonnet-5-5` works, read the first page. To check whether the model is still active and what retirement commitment applies, read the second. Claude Sonnet 5.5 is Active (legacy), with retirement not sooner than September 28, 2027.